The scoring rule of a TTL walk, which estimates Claude API prompt-cache hit rate from request timestamps, has two parts. Timestamps are sorted, and a request counts as a hit whenever its gap to the immediately previous request is <= the TTL (the cache's time to live). The previous request is the reference point because every cache read refreshes the entry. In Python, with timestamps and TTL in the same unit:

```python
def ttl_walk_hits(timestamps, ttl):
    ts = sorted(timestamps)
    return sum(1 for prev, cur in zip(ts, ts[1:]) if cur - prev <= ttl)
```